**Choosing a model for recruiting work: the criteria Braintrust applied**

Braintrust, an AI-powered recruiting platform, evaluated several large language models before selecting Claude. Anthropic's case study gives three reasons for the choice: performance, ethical AI capabilities and integration with Braintrust's tech stack. The questions below restate Braintrust's reasoning for a team making a similar decision.

**Is the output suitable for professional tasks?** Conducting interviews and writing job descriptions call for ethical, unbiased content, and the Braintrust team found that Claude excelled at producing it. This was the team's own assessment, and the case study attaches no model version to it. Emma Teng, Braintrust's Head of AI and Data, said that "Claude's ethical AI and safety-first design made it more attractive than other models."

**Can the model hold a long interaction?** A context window is the amount of text, counted in tokens, that a model can take in when producing a response. Braintrust found Claude's 200,000-token context window invaluable for lengthy exchanges. Teng pointed to interviews lasting 30 or 60 minutes: "We need to pass a lot of information to the model to produce the next response. This longer context window helped our implementation."

**Does it fit the existing infrastructure?** Braintrust's stack runs on Amazon Web Services (AWS), so Teng described access to Claude models in Amazon Bedrock as "a great advantage." Deployment proved easy for the team, which used AWS tools such as CloudWatch for monitoring and troubleshooting.